**`claude plugin eval init --bare <name>`**

`claude plugin eval init` is the Claude Code command (v2.1.269 or later) that asks about your plugin, proposes eval cases and graders, tries them and writes the files. It needs a terminal to ask its questions. The `--bare` form produces the blank template instead and is the one to run in CI:

```bash
claude plugin eval init --bare <name>
```